After adding account creation to a dog walking scheduler's Claude connector, its developer considers retiring the login page for connector traffic altogether.

The page stays. In signing in with Claude (beta), Claude adds `idp_hint=claude` to its authorization request only when the person picks **Continue with Claude** in a dialog box, and some people never see that dialog box. When the parameter is absent and the person isn't logged in, the authorization server shows its login page. Clicking the page's Claude sign-in button starts the server's sign-in request to `auth.claude.com`. Logging in another way leads to the permission screen, where the person allows Claude to access their account.

The Claude button belongs next to the other options because walkers who signed up with Claude have no password with the scheduler and need the button when they return.